`refresh.token_endpoint` is a field on `mcp_oauth` vault credentials in Claude Managed Agents (beta), the credential type for MCP servers using OAuth 2.0. Its value should be the token endpoint of the OAuth flow that issued the refresh token. Anthropic directs every refresh request to this URL, and the field is fixed once the credential has been created.